**Comparing two prompts against one shared history**

For an A/B test of two follow-up questions, you need two threads with identical history. Claude's beta message threads (header `message-threads-2026-08-12`) support this with a copy that costs no request to make. The copy's first turn does send the whole conversation in a new create request, and the two threads run independently from then on. You can't choose a midpoint, because the copy includes every turn so far. The SDK helper method is `thread.fork()` (C#, Go: `thread.Fork()`; PHP: `$thread->fork()`; Ruby: `thread.fork`).